**Decision guide: does the Scandit SDK plugin match your task?**

A developer browsing the Claude marketplace can check the Scandit SDK plugin against a project by asking three questions. Each answer rests on how the plugin's listing describes it.

**1. Which software development kit (SDK) are you integrating?**
The plugin consists of AI agent skills, and their stated purpose is integrating the Scandit Data Capture SDK. A project built on that kit matches the purpose. The listing names no other kit.

**2. What does the project need to capture?**
Three areas appear in the description: barcode scanning, ID capture and smart label capture. Work in any one of them falls within the stated scope.

**3. What kind of help is needed?**
According to the listing, the skills cover product selection, documentation and implementation guides. Someone still deciding which product to use would look to the first of these. A developer who wants reference material would look to documentation, and one who is ready to build would look to the implementation guides.

When the kit is the Scandit Data Capture SDK, the capture area is one of the three named, and the need is selection, documentation or implementation guidance, the task fits what the Scandit SDK plugin's listing describes.